The Fibtec DocuGen plugin for Claude Code is read-only. Its Claude marketplace listing names four actions that it cannot perform: it cannot upload, it cannot start, it cannot spend and it cannot download. What it does offer is lookup. A user can check their DocuGen credit and view the status and delivery facts of their documentation sessions, all from Claude Code.